**Q: What does the meeting prep skill in Claude for Financial Advisors call a portfolio it creates in my analytics platform?**

When the `/pre-meeting` skill in Anthropic's Claude for Financial Advisors plugin builds a new portfolio in the portfolio analytics platform (for example BlackRock Advisor Center), it tells Claude to save it as a saved household under this name pattern:

```
"{Household Name} — Pre-Meeting {YYYY-MM-DD}"
```

Each part has a job. The household name lets you find it, the "Pre-Meeting" label shows which skill produced it, and the date keeps it as the record of that particular prep. The skill also instructs Claude never to write over an earlier saved portfolio, so a previous prep's portfolio stays as it was.